Tradeoff levers on the Claude API (budgets, effort, model choice and multi-model architectures) exchange cost for intelligence, and the existence of some quality check does not always clear them. Two cases leave a lever uncleared. In the first, the project has an eval, but the lever affects a traffic class (a distinct workload) that the eval does not cover, so it is marked "needs an eval before applying". In the second, the sole check is the developer's own manual review, which gates free wins such as caching and never clears a tradeoff.